A `tools` override in `agent_with_overrides` becomes the complete tool list for that Claude Managed Agents session. The object, passed as `agent` at session creation to change an agent's configuration for one session, never merges its values with the agent's own. Any tool that the agent has and the override omits is absent from the session. The override therefore has to name every tool the session should have, the agent's existing ones included.